**Q: Our team uses the Commercial Counsel plugin from anthropics/claude-for-legal. My understanding is that review-proposals is the right skill if I just ask something like "what playbook updates are pending". Is that correct?**

Yes, that phrase is one of the triggers named in the skill's description. The `review-proposals` skill of the `commercial-legal` plugin is meant for three situations. The first is when the playbook-monitor agent, which proposes updates to the team's playbook, has surfaced proposals. The second is when the user says "review playbook proposals" or "what playbook updates are pending". The third is when the user wants to step through deviation-driven playbook changes.